Ravi manages identity for a manufacturer and wants new hires to receive their department's Claude features from the company directory, with no manual setup. On Claude Enterprise, SCIM directory sync supports this through two mechanisms that work together.

**IdP group-to-role mapping** controls which built-in role a member gets when provisioned. In the role mappings table at Organization settings > Organization and access, Ravi maps identity provider (IdP) groups to "Custom," so that custom role capabilities automatically govern new members' access.

**Group sync** pulls IdP groups into Claude so that they can be assigned to custom roles. It runs from Organization settings > Groups.

An organization that hasn't already enabled group mappings should not enable them during role-based permissions setup: doing so before all members are in mapped groups can cost members their access to the organization.